**Q: Getting a 403 while fetching a Claude Tag Bundle Domain. That can only be one thing, a missing scope on my key, right?**

Not necessarily. The Claude API's beta Get Bundle Domain endpoint, which returns one network rule of a Bundle, lists four error codes, and every one of them uses HTTP status 403:

- `api_key_scope_missing`
- `claude_tag_writes_not_enabled`
- `compliance_configuration_restricted`
- `organization_level_scoped_api_key_required`

Because the status is identical for all four, the 403 alone doesn't tell you which one you hit. Look at `error.details.error_code` in the response body to find the code. The endpoint can also return the Claude API's general HTTP errors.